**Q: Why does Claude Code on the web ask me to confirm when I hit Rewind? Can I make it stop?**

The prompt arrived with Claude Code 2.1.334 on December 1, 2026, which added a confirmation before Rewind in a cloud session, where there was no Undo. With no way to reverse the rewind there, the confirmation is your chance to back out. To stop seeing it, choose the "Don't show again" option. That release also added a separate confirmation in Claude Code on the web before regenerating or deleting a scheduled task's API token, so expect a prompt for those two actions as well.